Patterns in deal outcomes against one rival get their own place on a one-page sales reference. A team notes why it commonly wins when facing that rival, why it commonly loses, and which kinds of prospects lean toward the rival and which lean toward the team's own company. In the battlecard format from the competitive-brief skill of Anthropic's marketing plugin, this record sits under the heading Win/Loss Themes.